**Answering tool calls made inside a workflow run**

One stream is enough to serve tool calls from a dynamic workflow run in a Claude Managed Agents session (beta). Whichever of the run's threads asks for a tool confirmation, calls a custom tool, or uses a sandbox tool on a self-hosted sandbox, the event surfaces on the session-level stream, known as the primary thread. The client's response identifies the call by its `custom_tool_use_id` or `tool_use_id` and adds no thread identifier. To learn which of the run's threads issued the call, read the event's `session_thread_id`.